# Questions and answers about the productivity plugin's parts

These questions concern the productivity plugin that Anthropic publishes in its knowledge-work-plugins GitHub repository.

**Which commands install it?**
Two are needed, in this order. The first adds the repository as a plugin marketplace, and the second installs the plugin from that marketplace.

```
claude plugin marketplace add anthropics/knowledge-work-plugins
claude plugin install productivity@knowledge-work-plugins
```

**How many skills does it include?**
It has two. `task-management` provides markdown-based task tracking using a shared TASKS.md file. `memory-management` provides the two-tier memory system.

**What are the two tiers of memory?**
Working memory is kept in CLAUDE.md, and deep storage is kept in the memory/ directory.

**What is the memory for?**
The plugin calls this feature workplace memory. Its purpose is to teach Claude the user's shorthand, the people they work with, their projects and their terminology.

**Which project trackers can it sync tasks with?**
Among the included MCP connections, which link the plugin to outside tools, the project trackers are Asana, Linear, Atlassian, monday.com and ClickUp.

**Where does it discover action items?**
Email and calendar are connected through Microsoft 365 for action item discovery. Microsoft 365 is also the included office suite, used for documents.

**What are Slack and Notion used for?**
Slack is the chat connection, supplying team context and message scanning. Notion is the knowledge base connection, supplying reference documents.